**Why a session cannot grant its way to an excluded path**

On Windows (alpha), Anthropic Sandbox Runtime can give its sandbox group read access to parts of the user profile. Certain paths, called exclusions, are left out of this profile grant. Some are built in and some are added by the user. A session also grants paths of its own, so the runtime checks that those grants never reach an exclusion.

The check runs in `initialize()` before anything is granted and fails with `profile_exclusion_read_grant`. Each path is compared with the exclusions recorded with the grant after links, junctions, short names and case have been resolved. The command `srt-win acl grant` performs the same check on its own. With no profile grant recorded the check does not apply, because the profile is then unreadable by default.

For a protected path, three positions are refused: the excluded path itself, anything inside it, and anything above it. The temporary directory is treated differently in one respect: paths inside it are allowed, while the directory itself and paths above it are refused. A path above counts because grants inherit, so an excluded store created again beneath it would carry the grant.

Both `filesystem.allowRead` paths and write roots (`allowWrite`, and therefore the working directory) are checked, since a write root grants read too and its grant is kept between sessions. The profile directory, `AppData` and any other directory holding an excluded path cannot serve as a working directory. A narrower one, such as the project's own directory, is the right choice.

Two exclusions are wildcards: `EBWebView` under any directory of `%LOCALAPPDATA%` or `%LOCALAPPDATA%\Microsoft`. For these, "above" means that such a directory exists beneath the path now. The runtime looks at every session start, kept write roots included, and not continuously. An existing path that cannot be listed is refused as though it held a store.